An organization may want the Claude Code sandbox to ignore read permissions that developers add themselves while still accepting their read denials. In that arrangement, `filesystem.allowRead` paths count only when managed settings supply them, and `denyRead` entries continue to combine from every settings source. Setting `sandbox.filesystem.allowManagedReadPathsOnly` to `true` in managed settings produces this result; the key is ignored in user or project settings files.